The `auth` argument of `client.beta.vaults.credentials.create` defines a Claude Managed Agents (beta) vault credential in the Python SDK. With the type `environment_variable`, it names the variable, supplies the write-only secret, limits the hosts and picks the request parts to fill. The returned object reports the resolved settings under `auth.injection_location`, where the omitted `body` field comes back as false.

```python
env_credential = client.beta.vaults.credentials.create(
    vault_id=vault.id,
    display_name="Notion API key for sandbox",
    auth={
        "type": "environment_variable",
        "secret_name": "NOTION_API_KEY",
        "secret_value": "ntn_your-secret-here",
        "networking": {
            "type": "limited",
            "allowed_hosts": ["api.notion.com"],
        },
        "injection_location": {"header": True},
    },
)
if env_credential.auth.type == "environment_variable":
    location = env_credential.auth.injection_location
    print(f"header: {location.header}, body: {location.body}")  # header: True, body: False
```